The leasing team at a property-management firm can't save a password for a maintenance vendor's API so that Claude can use it. Their own rules mention nothing about that vendor, yet the request comes back with `credential_host_restricted`.

In the Claude Tag API (beta, Claude Enterprise organizations only), this error is returned when any of the organization's Bundles blocks the host on port 443, even a Bundle that belongs to another team. A block entry matches every port by default. The search has to cover each Bundle, listing its domain entries in Python:

```python
client = anthropic.Anthropic()

domains = client.beta.organization.claude_tag.bundles.domains.list(
    "capp_011CZkZjLP1cWxj5EtMmdgbq"
)

for domain in domains:
    print(domain.id, domain.match.hosts)
```

An entry that names the vendor's host and has the `block` action is the one to examine. The restriction concerns new credentials. Those that already exist follow the order of precedence: a channel's Bundles come before its workspace's, and a block entry wins at the same level.